**Can Claude get the numbers out of a CIM and into a spreadsheet?**

Every new deal starts with me retyping tables from a PDF into Excel, and it eats most of an afternoon. Is there any way Claude can take that over?

**Answer:** Yes. Claude for Financial Services can extract financial data from PDFs and other documents and put it into a structured Excel format. CIMs (confidential information memorandums), PIBs (public information books) and data packs are all examples of the documents it handles this way. Give Claude the CIM and ask for the financial data as a structured spreadsheet. One limit to keep in mind is that a large file, or many documents at once, may exceed Claude's input limit.